Reading every line of every change has become most of a release lead's week, and she has noticed that rules get applied unevenly from one review cycle to the next. The Deploy stage of Anthropic's AI-native SDLC playbook, a guide to the software development lifecycle (SDLC), describes another arrangement. In the traditional model, humans review every line of code and governance occurs in review cycles, often inconsistently. In the AI-native model, layers of agentic review take over that reading, and human review is reserved for regulated and critical code. Governance is enforced as the AI acts, with hooks serving as approval gates. The playbook's reasoning is that line-by-line manual review can't keep up once agents write most of the diff. It also states that humans remain accountable for every decision that requires judgment.